**Q: Will Claude Code tell me when my instruction files get too big?**

Yes. In the terminal, `/status` displays a warning when a file that loads at session start is too large. That covers a CLAUDE.md, a rules file, and a file brought in through an `@path` import. With a 200K context window, the warning begins at 40,000 characters for a single file.

Staying below that figure in every file doesn't guarantee a clean `/status`. Claude Code also warns you when files that are each under the per-file size add up to more than a combined limit.